An engineer at an architecture studio is building an assistant on the Claude API. Users upload site photos and long PDF specifications, ask hard questions about them, and want to see where each answer came from. The same lengthy material goes out with every request, and responses feel slow.

The Claude Academy course "Building with the Claude API" covers the features that match this list. Among Claude's extended features it teaches extended thinking mode, image analysis, PDF processing, and citation generation. Image analysis relates to the photos, PDF processing to the specifications, and citation generation to showing where an answer came from. For the slowness, the course teaches prompt caching strategies that optimize API usage and reduce latency.

Learners need Python proficiency, basic JSON knowledge, and an Anthropic API key. The course is marked as retiring soon.